**Q: Layout of one accumulator fixture case in Anthropic's PHP SDK?**

A case consists of two files that share a basename: `<case>.txt` and `<case>.json`. The `.txt` file is the captured raw HTTP streaming response, and the `.json` file is the message expected once that stream has been accumulated. In the `fixtures/` directory of anthropics/anthropic-sdk-php, each pair sits in one of two subdirectories, depending on the stream it covers: `ga/` holds cases for the `/v1/messages` stream, and `beta/` holds cases for the beta stream. These cases test the streaming accumulator, which folds streamed events into the same message that the non-streaming endpoint returns.